Brand Voice, Tribe AI's plugin for Claude Cowork, includes a brand-voice-enforcement skill that warns against confusing voice with tone. In its model, voice is the brand's personality, values and identity, while tone covers formality, energy and technical depth. When a user asks for "casual" content, the skill tells Claude to adjust the tone by lowering formality and raising energy. Claude is told not to change the voice, because the brand's personality stays the same.